**My serializer writes `null` for unset fields. Harmless for Claude Tag updates, since null means "no change"?**

No, `null` is an instruction to clear. In a `settings` object sent to the Claude Tag API (beta, Claude Enterprise only), leaving a setting out keeps it unchanged, while sending `null` clears the stored value so that the channel or workspace inherits it again. Take this body:

```json
{"settings": {"enabled": true, "guest_policy": null}}
```

It turns Claude on, drops the stored guest policy in favor of the inherited one, and leaves the other four settings alone. Configure your serializer to omit the fields that you don't mean to touch. Two cases have their own rules for clearing: the reply mode (`reply_mode`) and a restricted pool.